Two engineers at a livestream shopping service disagree about chat screening. One wants Claude Opus 5, and the other believes that Claude Opus 4.8 would save money.

Anthropic's content moderation estimate puts the two models at the same cost. Moderating 1 billion 100-character posts per month is estimated at $180,500 USD per month with either Claude Opus 5 or Claude Opus 4.8. With MTok meaning one million tokens, each model's calculation is:

- Input: 28,600 MTok at $5.00/MTok is $143,000
- Output: 1,500 MTok at $25.00/MTok is $37,500
- Total: $143,000 + $37,500 = $180,500

Switching between them changes nothing in this estimate. If cost is the concern, Claude Haiku 5.5 is estimated at $3,610 USD per month for the same workload. Actual costs might differ from these estimates, which are based on Anthropic's batch processing moderation prompt.